**Claude finished answering, yet my iTerm2 tab still shows the progress bar from Claude Code. Is it stuck?**

Most likely something is still running. Claude Code's terminal progress indicator does not clear just because a turn has ended: it remains on display for as long as background subagents or dynamic workflows are still going, and it disappears when the session becomes idle. The indicator therefore tells you whether the session as a whole is busy.

The `terminalProgressBarEnabled` setting, which is `true` by default, controls this indicator. Claude Code reports it only in ConEmu, Ghostty 1.2.0 or later, and iTerm2 3.6.6 or later. If you'd rather not have it, set the key to `false` or switch off **Terminal progress bar** in `/config`.